**Picking a sensible policy for most tools**

*I'm drafting team guidance for our Claude Managed Agents setup. Which permission policy should I tell people to reach for first, and when should they deviate?*

Recommend `auto` for most tools. With that policy, the server determines whether each tool call is allowed, denied, or sent to you for approval. On Anthropic-hosted Claude Managed Agents (beta), the checks that `auto` performs aren't billed.

The case for deviating is mandatory human approval. Since `auto` can run a call that nobody approved, it doesn't guarantee a person sees every call. Where someone must approve each one, your guidance should say `always_ask`, under which every call waits for approval.